An engineer building a real-estate comparison agent gave every agent the same tool list. Now she wonders how to stop helpers from spawning helpers of their own, and how long each kind of agent should be allowed to loop.

The Python Claude Cookbook notebook "Multi-agent teams under latency pressure and budgets" (September 18, 2026) separates the roles through tool lists passed to `run_agent`, its Messages API agent loop. `TASK_TOOLS` holds your own tools:

```python
# lead
tools=[*TASK_TOOLS, CREATE_SUBAGENTS, SEND_MESSAGE, WAIT_FOR_MESSAGE]
# helper
tools=[*TASK_TOOLS, SEND_MESSAGE, WAIT_FOR_MESSAGE]
```

Only the lead has `CREATE_SUBAGENTS`, the spawn tool. Both roles share the task tools and the two messaging tools. Helpers run with `report_to="lead"`, which delivers their final text to the lead automatically, and with `max_turns=15`. The lead passes no `max_turns`, so it keeps `run_agent`'s default of 40 turns.